`Request` and `MessageCreateParamsNonStreaming` are the Python SDK types that describe each entry of a batch in Claude's Message Batches API. For prompt caching, every entry reuses one `system` list whose large text block is marked `ephemeral`, and only the user message varies.

```python
import anthropic
from anthropic.types.message_create_params import MessageCreateParamsNonStreaming
from anthropic.types.messages.batch_create_params import Request

client = anthropic.Anthropic()

system = [
    {"type": "text", "text": "You analyze literary works.\n"},
    {
        "type": "text",
        "text": "<the entire contents of Pride and Prejudice>",
        "cache_control": {"type": "ephemeral"},
    },
]
prompts = {
    "characters": "Describe the main characters.",
    "style": "Comment on the writing style.",
}

message_batch = client.messages.batches.create(
    requests=[
        Request(
            custom_id=custom_id,
            params=MessageCreateParamsNonStreaming(
                model="claude-opus-5-6",
                max_tokens=1024,
                system=system,
                messages=[{"role": "user", "content": prompt}],
            ),
        )
        for custom_id, prompt in prompts.items()
    ]
)
```

Hits remain best-effort.